Of the 22 tools listed for one cryptocurrency analysis plugin for Claude, most are named for data or analysis, such as `get_crypto_quotes_latest` or `btc_deep_analysis`. Two are named for skills instead, one for finding and one for executing: `find_skill` and `execute_skill`. This pair is part of the tool list of CoinMarketCap, a plugin in the Claude marketplace.